A sales enablement manager has connected only his call recordings and team chat, reasoning that the best reps' conversations show how the company talks. He asks Claude to gather the brand materials and the run does not go ahead.

That halt is what the discover-brand skill in the Brand Voice plugin calls for. When zero document platforms (the storage tools that hold formal brand files) are connected, it tells Claude to stop and ask the user to connect at least one before running discovery: Google Drive, SharePoint, Notion, Confluence or Box. The skill's reasoning is that brand guidelines and style guides almost always live on one of these, while Gong, Granola and Slack transcripts are valuable supplements but unlikely to contain formal brand documents. His fix is to connect one of the five.